**Telling apart failures when creating a federation rule**

A client that creates federation rules (rules that bind an external OIDC identity to Anthropic) through the Claude API has two kinds of failure to handle. One kind is the set of general HTTP errors that every method can produce. The other is a code listed specifically for `POST /v1/organizations/federation_rules`, such as the 403 code `sandbox_egress_restricted`. To find a code of the second kind, parse the response body and follow the path `error`, then `details`, then `error_code`, written in full as `error.details.error_code`.